Deliberate boundaries, in a Claude API integration that relies on preserved thinking, are the three points where the system prompt is rendered again: a new conversation, a reset invoked by the user, and a request after compaction that sends no thinking blocks. Between them the stored prompt bytes are resent unchanged, because models like Claude Haiku 5.5 and Claude Fable 5.1 check each replayed thinking block against the `system` prompt it was produced under. Each boundary is declared in the logs so that a prompt diff found there is not mistaken for a bug.